# Troubleshooting: a Claude Agent SDK call reports zero cost or no result

**Symptom.** A `query()` call in the TypeScript or Python Claude Agent SDK did real work, but it ended without a final result message. Alternatively, it ended with an `error_during_execution` result whose `usage`, `total_cost_usd` and `modelUsage` are all zero.

**Cause.** The Claude Code process crashed. After a crash the final result is either missing or may hold zeroed cost fields, so the totals must be rebuilt from messages received earlier.

**Fix 1: fall back to the previous result.** Look for the result of the turn before the crash. In streaming input mode, where one `query()` call carries several user turns and each turn emits a result, that earlier result holds the running total. It is of no use in two situations:

- No result arrived before the crash.
- The preceding turn was the `/clear` itself, so its result reflects only the reset.

**Fix 2: add up assistant message usage.** If Fix 1 is unavailable, sum the `usage` on assistant messages and count each API response once. Parallel tool calls produce several messages with the same ID, so skip IDs already seen. In single-shot mode, include all the messages. In streaming input mode, include only those that came after the last result.

**What Fix 2 cannot restore.** The sum gives the main loop's input and cache tokens. Subagent usage is not recoverable this way, and neither are output tokens or USD cost. The obstacle is that an assistant message's `output_tokens` is a placeholder: Claude Code copies it from what the API had reported at `message_start`, before generation, and every message from the same API response repeats that early number.